Prompt injection works by passing off untrusted text as an instruction. In a Claude API support bot, a customer could type a block that imitates the operator's own `<system-reminder>` tags, because those tags are plain text inside a user turn. Tool content can be forged in the same way. Moving the real instruction elsewhere costs nothing in prompt caching terms, since both approaches have an identical caching profile. The destination that user-visible input cannot spoof is the mid-conversation `role: "system"` message, on models and platforms that offer it (Claude Sonnet 5 does not).